# Reference: context size, caching and pricing keys in Claude Code 2.1.334

Three changes in Claude Code 2.1.334 (December 1, 2026) touched how much context a session keeps, how a system prompt is cached, and how prices are configured.

**Auto-compact window.** This is the size that `/autocompact` sets, and the release added a row by that name to `/config` for viewing and changing it. The per-model auto setting became near 400K on most current 1M models, and this applied to `-p` and SDK runs as much as to interactive ones. The change was described as rolling out; sessions on third-party providers, and sessions with telemetry off, had it already.

**System prompt boundary.** A prompt given through `--system-prompt` can contain a line reading `__SYSTEM_PROMPT_DYNAMIC_BOUNDARY__`. The release gave whatever sits above that line a cache breakpoint of its own under any of these conditions: on Bedrock, on Agent Platform, on Foundry, through gateways, or with experimental betas turned off.

**Pricing keys.** New keys were added in two places, and the spelling differs between them:

| In `modelPricing` | In gateway `pricing.overrides` |
|---|---|
| `cacheWrite5m` | `cache_write_5m` |
| `cacheWrite1h` | `cache_write_1h` |
| `longPrompt` (for Haiku 5.5) | `long_prompt` |

Use the camel-case names in `modelPricing` and the underscore names in the gateway config. Existing configurations remain valid, because the old keys continue to work.